During code review of a recipe-import agent, a teammate notices that the file handler checks locations only when reading. Writes, deletes and moves pass through unchecked, and a secrets file sits two directories above the notes folder.

The agent uses the Claude memory tool, where Claude requests file operations and the application executes them. A malicious path such as `/memories/../../secrets.env` begins with the expected prefix yet climbs out of `/memories`. This is a directory traversal attack, and the implementation must prevent it by validating every path in every command.

That covers `view`, `create`, `str_replace`, `insert`, `delete` and `rename`. The `rename` command carries two paths, and both need the check:

```json
{
  "command": "rename",
  "old_path": "/memories/draft.txt",
  "new_path": "/memories/final.txt"
}
```

A handler that validates `old_path` alone would let `new_path` point outside the memory directory.